**Forced tool use on Claude Sonnet 5.6**

Forced tool use, where a request requires the model to call a tool, returns errors on Claude Sonnet 5.6. Replace it with `auto` and strict tools. This Messages API migration step applies to six starting models: Claude Sonnet 5, Sonnet 4.6, Sonnet 4.5, Sonnet 4, Haiku 5.5, and Haiku 4.5. The checklist for Claude Sonnet 5.5 doesn't include it.